**Q: I remember that Google Cloud calls to Claude put the model in the URL and the version in the body. Same for the Anthropic-managed option?**

No, that pattern belongs to Google Cloud (Google managed). The Google Cloud (Anthropic managed) example for the beta Create a Message endpoint of the Messages API handles both values as the direct Claude API example does. The API version is a header:

```bash
-H 'anthropic-version: 2026-10-21'
```

The model is a field in the JSON body:

```json
"model": "claude-opus-5-5"
```

The model ID has no prefix. When you port the direct Claude API example to Anthropic-managed Google Cloud, these two lines stay as they are, and the URL and the bearer token are what change.